Not every organization sees the same number of steps when setting up Claude in its Slack channels. One that has already installed the Claude GitHub App never gets the skippable Connect GitHub step. The Buy usage credits step shows up only for an organization that has no credits and pays by card in US dollars. Both conditional steps, GitHub and then credits, fall between the two that bracket Claude Tag setup on Team and Enterprise plans: Pair your Slack workspace at the start and Launch Claude Tag at the end.